ZDR, short for zero data retention, is not available for Claude Managed Agents, a beta product on Claude Platform. Its status is "Not eligible", and that covers webhooks, the feature that notifies a registered HTTPS endpoint when major events occur. One exception exists: self-hosted Managed Agents under Legacy ZDR. A developer who needs ZDR and whose setup is anything other than self-hosted under Legacy ZDR cannot get it for Managed Agents.